Sitters on a pet-sitting marketplace can remove a linked account or erase their profile altogether. The app caches a list of each sitter's linked services, and stale rows linger after removal because nothing tells the cache that a stored login is gone.

Claude Managed Agents (beta) keeps those logins as credentials in a vault, one vault per sitter, and reports removals through webhooks. The event `vault_credential.deleted` fires in two cases: a credential is deleted directly, or it is deleted as a result of its vault being deleted. Deleting a vault emits `vault.deleted` together with one `vault_credential.deleted` for each credential it held, so a vault with five credentials yields six events.

Deletion is a hard delete and the record is not retained. Archiving is the separate operation that keeps records, and it has its own events, `vault.archived` and `vault_credential.archived`.